**Who can read old Transcripts after the storage destination is deleted?** *We plan to hand the bucket to another team, and I believed the delete wiped it.*

Anyone with access to the bucket and its key can read them. Deleting a storage destination for Enterprise Frontier Safeguards (EFS, in beta) on Claude Platform ends Anthropic's use of your Amazon S3 bucket but removes nothing from it. Transcripts, Safety Cases, and your team's responses can all still be there, so a team that receives the bucket and key could open them. If the bucket is going to serve as customer-owned storage again, empty it before anyone uses it that way, and include earlier file versions in the cleanup.